The policy-starter skill in the ai-governance-legal plugin, part of Anthropic's claude-for-legal GitHub repository, gives Claude the instruction "Don't invent policy language." When it drafts an AI usage policy, each substantive rule has to meet one of two conditions: it is traceable to a cited source, or it carries the flag `[review — adapted, no direct source]`.